**Q: I called `stream.attachVideo()` in my Zoom Video SDK for Web app and assumed it puts the video on the page by itself. Isn't that what "attach" means?**

One more step is yours. In the pattern shown by the Zoom plugin for Claude, `stream.attachVideo(userId, quality)` is awaited and returns a video element. Your app then adds that element to a container in the DOM, the page's element tree, with `appendChild()`:

```javascript
const element = await stream.attachVideo(userId, VideoQuality.Video_360P);

const container = document.getElementById(`video-${userId}`);
if (container) {
  container.appendChild(element);
}
```

Check two things in your code: that you `await` the call and keep what it returns, and that you append the returned element to the container where the participant should appear.